Tag-only grouping in the Usage and Cost Analytics API combines all claude.ai projects that share a project tag value into one row. A project tag is a label such as `cost_code` that a Claude Enterprise organization sets on a project, and this reporting is in beta. Take two projects tagged `CC-4410` that cost $864 and $300: they appear together as $1,164 USD. Usage with no value merges as well, so $500 spent outside any project and $150 from an untagged project form a single `null` row of $650 USD.